When a Sign in with Claude token refresh returns `invalid_grant`, the user may insist that they never unlinked the app, and they may be right. In this beta service, a different action on claude.ai can lead to the same failure. A developer tracing the cause can ask whether the user clicked **Log out of all devices**, which is one of the possible triggers for that error.